**Stopping a broken schedule from failing every day**

To keep a misconfigured scheduled agent from failing over and over, Claude Managed Agents pauses the deployment on permanent errors and records why in `paused_reason`. A missing vault (`vault_not_found_error`), an archived agent (`agent_archived_error`) and an archived environment (`environment_archived_error`) all count as permanent, while rate limits and backend errors are transient and cause no pause. Both kinds show up in history, because every trigger leaves a deployment run record with `error.type` filled in if no session resulted. Anthropic's Sentry triage quickstart shows that history with:

```bash
uv run python runs.py
```